When a Claude Enterprise member who is not an Owner needs to review the organization's security settings, that member's custom role must include Security posture access. Owners and the Primary Owner are also able to view the page. All of them follow the same path on the web, Organization settings > Security posture, which opens Security Center.